**Can a benchmark launched from Claude Code just use the API key in the shell?**

*I've been having Claude Code run timing scripts for my Claude API app, and they pick up whatever is in the environment. Any reason to worry?*

There is one. The shell may hold Claude Code's own credential and base URL (the address that API requests are sent to), which need not be your application's. For a billed timing run, check the credential variable and base URL against the application's own config or code. The `/claude-api latency-optimize` workflow does this check and names both in a line before the run starts. When you leave it running unattended, those details appear in the plan it states before you go, and if the code doesn't settle which credential and base URL the application uses, that run doesn't happen.